Briefs, SOPs (standard operating procedures), templates, meeting notes, client reports, tabs, review, sharing, accessibility, and read-only Docs API planning are all kinds of Google Docs work. One Claude marketplace plugin packages 12 skills for these areas. Its developer is Automations.app, and the name under which it is listed is Google Docs Skills - Automations.app. The API portion is described as read-only planning.